Claude artifacts, the content that Claude makes for a user, can leave Claude in two ways. They can be downloaded into common file types, including PowerPoint, Google Slides, PDF, MP4, and HTML. Visuals, slides, dashboards, and animations can also be sent to tools the user already uses, so the work continues there.